**`@file` references and text you didn't write**

An `@file` reference is a string starting with `@` that the `ant` CLI for the Claude API replaces with the contents of the named local file. The rule applies to strings in a stdin body, whoever wrote them. When a body can contain text outside your control, escape any leading `@`, written `\\@` in JSON. Left unescaped, the string makes `ant` send that file.

```sh
ant beta:agents create <<'JSON'
{"name": "Support Agent", "model": "claude-sonnet-5-6", "system": "\\@support is the team handle."}
JSON
```